**What the SDK tool runner takes over**

Anthropic's SDK tool runner executes Claude's tool calls automatically. It manages three jobs that a developer on the Claude Messages API would otherwise code by hand: the `tool_use` loop (calling the API again each time Claude stops to call a tool), the formatting of tool results, and retries. For most use cases it is the simpler choice and needs much less code than a manual loop. It has one stated limit: async tools are not supported.